**Q: I stepped away for a while, and when I came back Claude Desktop said "Your session has expired." My agency uses Claude for Government. Is something broken, and do I need to file a ticket?**

That message is expected once the idle timeout has passed. In Claude for Government, the tenant, which is your agency's deployment, sets an idle timeout, and Claude Desktop shows **Your session has expired** after that period. How long it takes depends on what your tenant has set. To get going again, sign in once more, and the app reconnects.